A freelance developer building a tool for an architecture studio has a file's ID and needs the file itself. His first attempt used `GET /v1/files/{file_id}`, which turned out to be the wrong address for the job. In the beta Files API of the Claude API, that request is Get File Metadata. The Download File operation is a `GET` request to a longer path, `/v1/files/{file_id}/content`:

```
GET /v1/files/{file_id}/content
```

Here `{file_id}` is a placeholder that he replaces with the ID of the file he wants. Both operations use `GET` and both name a single file, so the trailing `/content` segment is the only thing in the method and path that separates a download from a metadata request. His fix is to append `/content` to the path he already built.